**Q: Our admin tool is written in Rust, and I'd love to add and revoke shares on an organization plugin from it. Does `shares()` let me do that?**

It only lists them. In the Anthropic Rust SDK, the beta accessor `client.beta().organization().plugins().shares()` has a single method, `list(ShareListParams)`, so you won't find a create, update or delete method there.

The `list` call sends `GET /v1/organizations/plugins/{plugin_id}/shares`, where `plugin_id` identifies the plugin whose shares you want to see. Awaiting it returns `Page<BetaPluginShare>`, a page whose items are `BetaPluginShare` values.

```rust
// params: ShareListParams
// returns Page<BetaPluginShare>
client.beta().organization().plugins().shares().list(params).await
```